`AnthropicClient` in version 13 of the C# `Anthropic` package, which uses Claude API version `2026-10-21`, holds a single credential. That credential comes from `ApiKey`, `AuthToken` or `ClientOptions.Credentials`. Version 12 allowed a client to have an API key and an authentication token at once and sent each in its own header. In v13, setting a second credential throws an `ArgumentException`.

```csharp
AnthropicClient client = new() { AuthToken = token };
```